**Message threads are outside HIPAA eligibility**

Message threads let the Claude Messages API keep a conversation on the server for a short time, so that later turns send only new messages. The feature is in beta, and its HIPAA status is "Not eligible". That status covers `/v1/messages` requests that include the `thread` parameter, so a workload bound by HIPAA requirements cannot depend on them. Threads also don't support organizations that have HIPAA readiness enabled.